**Claude Tag rate limits that keep appearing across channels**

Engineering, sales and design have all complained to Naomi this week: Claude in Slack keeps posting "I hit API rate limits" in their channels. She manages the organization's Claude account at claude.ai and has been telling everyone to wait and try again.

For an occasional message, that advice is right. Claude Tag, the Claude app for Slack, retries automatically, and mentioning `@Claude` in the same thread lets it pick up where it stopped. Constant recurrence across channels points to something larger: the organization's sustained traffic is above its rate limits.

As the admin, Naomi has two remedies. She can stagger heavy use so that large tasks don't all run at once, or she can contact the organization's account team about limits. Rate limits concern request rate and are separate from the channel spend limit.